`HttpResponseFor<Message>`, imported from `com.anthropic.core.http`, is the result type of a message request made through `withRawResponse()` in the Anthropic Java SDK. Its `statusCode()` method returns the HTTP status as an `int`, and `headers()` returns a `Headers` object from the same package. When the application also wants the Claude API response as a typed `Message`, `parse()` deserializes the body.

```java
import com.anthropic.core.http.Headers;
import com.anthropic.core.http.HttpResponseFor;
import com.anthropic.models.messages.Message;

HttpResponseFor<Message> message = client.messages().withRawResponse().create(params);

int statusCode = message.statusCode();
Headers headers = message.headers();
Message parsedMessage = message.parse();
```